A veteran claims specialist hears that an AI tool now calculates injured workers' benefits and wonders how accurate it was at the start, and what became of people in jobs like hers. Anthropic's customer story about DXC Technology answers both for one case. DXC built a workers' compensation Smart App, its term for a purpose-built agent for a single job, running on Claude. The app was 80% right on the first pass. The remaining 20% of decision-making went to claims experts, and their review further trained the model. In that project, then, experts had two roles: they took the portion of decision-making that the app did not settle, and their review fed back into it. The calculation involved was pre-injury average weekly earnings, which determines what an injured worker receives while recovering.